Key replacement is the response to avoid when the Claude API restrictions on limited sandboxes block a call. If code in a Claude Managed Agents (beta) cloud sandbox with `limited` networking uses another Claude organization's key, do not replace it with an API key or access token from the session's organization, which is the organization that runs the session. Find the calls that the restrictions affect and move them out of the sandbox.